**A month of activity for the whole organization**

A chief of staff is preparing a monthly leadership update and wants to show how much the whole company used Claude over the past four weeks. She has no use for a person-by-person list, only a picture of the organization across a stretch of dates.

The Claude API's organization Analytics endpoints include one for this job, named Get Activity Summaries:

```
GET /v1/organizations/analytics/summaries
```

It returns organization-wide activity summaries for a date range. That range is why it suits her update: the Analytics endpoints for users, chat projects, connectors, plugins, skills and artifacts each report on a given day. In the `/summaries` response, each per-day entry is an `AnalyticsSingleDayActivitySummary` object, so she can chart the four weeks day by day.